**`skills` in Create Agent (Claude Managed Agents)**

`skills` is an optional array that makes skills available to an agent created with the Claude Managed Agents endpoint `POST /v1/agents` (beta, header value `managed-agents-2026-04-01`). An Anthropic-managed skill uses `"type": "anthropic"` and a `skill_id` of 1–64 characters, for example `"xlsx"`. Its optional `version` pins a version and defaults to the latest when omitted. A user-created skill uses `"type": "custom"` together with its own `skill_id`.

```json
{
  "skills": [
    {"type": "anthropic", "skill_id": "xlsx"},
    {"type": "custom", "skill_id": "<custom-skill-id>"}
  ]
}
```